**Q: As far as I know, the Claude Code CLI can only go back to my latest conversation. I have an older session named auth-refactor that I want to finish. Am I out of luck?**

No, the CLI can resume a particular session. The "latest conversation" behavior belongs to `claude -c`, which continues the most recent conversation in the current directory. To choose the session yourself, use the `-r` flag in the form `claude -r "<session>" "query"`. The first argument identifies the session by either its ID or its name, and the second is the prompt you want to send. For your case:

```bash
claude -r "auth-refactor" "Finish this PR"
```

If you have the session's ID, put that in place of `auth-refactor`.